Platform engineer Ingrid has a wish list for Claude Code. It should know her team's release procedure, reach an outside ticketing service, automate a recurring workflow, hand off side jobs and interact with pages in a browser.

Claude Code's built-in tools are the foundation, and extensions form a layer on top of its core agentic loop of gathering context, taking action and verifying results. Each wish maps to one extension:

- **Skills** extend what Claude knows, which suits the release procedure.
- **MCP** connects Claude Code to external services, through MCP servers that she configures.
- **Hooks** automate workflows.
- **Subagents** take offloaded tasks.
- **Claude in Chrome** handles browser interaction.

Ingrid chooses by need and configures the extensions she wants. When she runs `claude` in a directory, Claude Code gains access to the extensions she has configured.